**The backup folder that holds more than chats**

Before reimaging a lawyer's laptop, helpdesk technician Priya exports the user's Claude conversations from Office so they survive the rebuild. She is about to drop the folder on the team's open file share.

She should not. An export of a user's Claude for M365 add-in data copies local storage, so it carries sign-in credentials alongside the conversation text. The whole export folder is to be treated as a secret.

Priya's next idea, deleting the local storage folder from the export, does not fully clean it. The export also includes connector tokens from `claude-mcp-gateways`, the store holding tokens for connectors that the deployment configures and the user has authorized. Those tokens remain after the local storage folder is gone.

She should also tell the lawyer to expect a login prompt, because a rebuilt machine signs in again regardless.